An IT trainer at a mid-sized manufacturer is drafting an onboarding checklist so that each employee can install and configure Claude in Slack. He has also booked time to switch it on himself, although he isn't an Owner.

Neither step matches how Claude Tag works. Claude Tag, available on Team and Enterprise plans on Anthropic's first-party service, is set up once, at this address:

```
claude.ai/admin-settings/claude-tag
```

The person doing it must be an Owner in the Claude organization, so the trainer hands that task over. After the Owner launches, everyone in a channel Claude is in can use Claude Tag immediately, with no per-user setup, unless an Owner has restricted who can use Claude. His checklist can shrink to showing people how to mention `@Claude` in a channel.